Organization settings > Capabilities is where Claude's voice mode, the two-way spoken conversation feature, can be switched off for an organization on a Team or Enterprise plan. An Owner or Primary Owner can make the change. Doing so also disables voice calls in Claude Code. Dictation, which converts speech into typed prompts, and read aloud are unaffected.